A recipe app's developer has opened a fresh AWS account for a Lambda function that asks Claude for ingredient substitutions. He wants AWS to vouch for the function's identity to Anthropic, and he assumes a new account can issue such proof right away.

It cannot until one setting is changed. Workload Identity Federation (WIF) lets the function authenticate to the Claude API with a token from the AWS STS `GetWebIdentityToken` API, and that API depends on **Outbound web identity federation**. This is an account-level flag, and it is off by default.

In the AWS console, he opens **IAM**, selects **Account settings**, and enables **Outbound web identity federation**. The same change can be made programmatically with Python and boto3:

```bash
python3 -c "import boto3; boto3.client('iam').enable_outbound_web_identity_federation()"
```

The flag applies to the AWS account, so it is set there and not on the function.